Two servers behind a load balancer could each register the same end customer with the Claude API and end up holding different identifiers, because every call to `POST /v1/user_profiles` makes a new user profile. The fix is to create once, write the result to your customer record, and let all service instances look it up there. The value to write is the `id` of the returned `"user_profile"` object, a string such as `uprof_011CZkZCu8hGbp5mYRQgUmz9`.